**Decision guide: choosing a Claude Tag sub-resource in the Anthropic Python SDK**

Claude Tag administration in Python uses the beta namespace `client.beta.organization.claude_tag`. Its sub-resources `slack_channels`, `slack_workspaces` and `bundles` are all served under /v1/organizations/claude_tag/. Pick by the object you are handling, then confirm that the operation exists for it.

**If the object is a Slack channel,** use `slack_channels`. Create one with `create(**params)`, which posts to /v1/organizations/claude_tag/slack_channels. Fetch one with `retrieve(id, **params)`, a GET on /v1/organizations/claude_tag/slack_channels/{id}, and change it with `update(id, **params)`, a POST on that {id} path. All three return `BetaClaudeTagSlackChannel`.

**If the object is a Slack workspace,** use `slack_workspaces`, and plan around reading and updating. `retrieve(id, **params)` is GET /v1/organizations/claude_tag/slack_workspaces/{id}, `update(id, **params)` is POST on the same path, and each returns `BetaClaudeTagSlackWorkspace`. `list(**params)` calls GET /v1/organizations/claude_tag/slack_workspaces for a `SyncPageCursor[BetaClaudeTagSlackWorkspace]`. The SDK reference lists no create or delete method for workspaces, although channels have both.

**If the object is a bundle,** use `bundles`. `create(**params)` posts to /v1/organizations/claude_tag/bundles, `retrieve(bundle_id)` is GET /v1/organizations/claude_tag/bundles/{bundle_id}, and `update(bundle_id, **params)` is POST on the {bundle_id} path. Each gives a `BetaClaudeTagBundle`. `list(**params)` is a GET on /v1/organizations/claude_tag/bundles and returns `SyncPageCursor[BetaClaudeTagBundle]`. No delete method is listed for bundles.

The signatures differ in one more way. Channels and workspaces call their identifier `id` and accept `**params` on `retrieve`, whereas bundles call it `bundle_id` and their `retrieve` takes that ID alone.